The `configLibrary/` files of Claude Desktop on third-party (3P) store API keys saved in the in-app configuration window, encrypted with the operating system's secure storage where the app can use it (Claude Desktop 4.4212.0 or later). Only the secure storage of the OS user account that saved a key can decrypt it, so a copy of these files alone can't be decrypted elsewhere. The key does decrypt on another device if that account's secure storage moves with the user, for example in a Windows roaming profile that carries the user's DPAPI keys.